**`tool_removal` blocks and system messages for safety releases**

A `tool_removal` block, carried in an appended system message with the matching beta header, removes a tool from a Claude API conversation while `tools` stays the same. An appended `role: "system"` message delivers a changed instruction while the top-level `system` stays the same. Both need a model that accepts system messages. On models with preserved thinking, such as Claude Opus 5.6, use them when a release removes a tool or changes an instruction for safety, so the change reaches running conversations too.